Ingrid is defining a typed structure in her museum's cataloguing service to hold whatever comes back after an exhibit note is edited, and she would rather not guess field names from logs.

A successful (200) response from the Claude API's Update a Memory endpoint, a beta part of memory stores, is a memory object with ten fields: `id`, `content_sha256`, `content_size_bytes`, `created_at`, `memory_store_id`, `memory_version_id`, `path`, `type`, `updated_at` and `content`. The `type` value is `"memory"`.

```json
{
  "id": "id",
  "content_sha256": "content_sha256",
  "content_size_bytes": 0,
  "created_at": "2019-12-27T18:11:19.117Z",
  "memory_store_id": "memory_store_id",
  "memory_version_id": "memory_version_id",
  "path": "path",
  "type": "memory",
  "updated_at": "2019-12-27T18:11:19.117Z",
  "content": "content"
}
```

Ingrid makes `content` nullable in her structure, since it is `null` under `view=basic`, the default for updates, and is included when she requests `view=full`.